The Claude Console setup for customer-owned storage on Amazon S3, part of the Enterprise Frontier Safeguards (EFS) beta, has four steps:

1. Update the cloud organization's policies to allow access from select external accounts.
2. Create the bucket and its encryption key.
3. Create the roles that give Anthropic access to the bucket.
4. Connect the bucket in the Claude Console and test the setup.

After the test passes, the bucket can be used in a workspace, where it holds that workspace's Sealed Safety Data.